**Existing blocks survive Claude's December 9 connector change**

An admin who has already blocked a write tool may wonder whether the block will be undone once off-by-default tools begin turning on. It will not, according to Anthropic: saved settings are kept through the change that starts December 9 for Claude's Microsoft 365 connector in eligible Team and Enterprise organizations that first added it before November 9. Whether the block was placed on one tool or on the connector itself, the setting remains Blocked.